All laptop traffic at Viktor's firm goes through an HTTPS proxy. As the network engineer, he wants Claude Code to keep confirming that it is talking to the same internal sign-in server it first trusted.

With Claude apps gateway, the Claude Code CLI fingerprints the gateway's TLS leaf certificate on first connect and pins it per hostname. It checks the pin again during sign-in, on silent session refreshes, and on managed-settings fetches. Inference requests use standard TLS validation without the pin.

Requests routed through an HTTPS proxy skip the pin check. To keep them direct, Viktor adds the gateway host to `NO_PROXY` on developer machines:

```bash
export NO_PROXY=claude-gateway.internal.example.com
```

If those machines also set lowercase `no_proxy`, he adds the host there too, or model requests still go through the proxy.